The orchestrator-subagent pattern is a hierarchical way to coordinate multiple LLM agents: a lead agent spawns specialized subagents for specific subtasks and manages them. It is the pattern that Anthropic's article "Building multi-agent systems: When and how to use them" (January 23, 2026) concentrates on, while acknowledging others such as agent swarms, capability-based systems and message bus architectures. Anthropic describes the orchestrator-subagent pattern as a straightforward coordination model and as a good starting point for teams that are new to multi-agent systems.